**Our WorktreeCreate hook makes a plain directory, not a Git worktree. I assumed Claude Desktop checks for unsaved work before cleanup anyway. Does it?**

Not for a plain directory. When a user deletes an SSH remote session in Claude Desktop 19.28495.1 or later, Claude Desktop runs the host's `WorktreeRemove` hook, which can delete the folder that `WorktreeCreate` made. Its built-in check covers a Git worktree with uncommitted changes, and in that case it doesn't run the hook.

With a folder outside Git, your `WorktreeRemove` hook is the only thing that can protect unsaved work. Write it to look for unsaved work and to stop with an error when it finds any.